**Is there a sandbox version of Claude where I can try my MCP server before I submit it to the directory?**

No. Claude has no separate staging environment for connectors, so your testing happens in production, against the real Claude client. Take the URL of your running MCP server and add it to Claude as a custom connector, which is a connector you add by URL instead of installing it from a directory listing. Do this before you submit the server to the Connectors directory. Claude then reaches your server the way it will for your users, and you can check the connection, the list of tools, and real tool calls in a chat.